`CLAUDE.md` and skills are two places to put instructions for Claude Code, and each owns a different kind of rule. `CLAUDE.md` is for conventions that apply all the time, such as naming rules or where files go. A skill, a folder containing a `SKILL.md` file, is for procedures and reference material tied to one particular kind of task. Claude follows both as instructions, so a rule it must not be able to skip goes in a hook instead.